**Q: Why does DoorDash want people to write up their AI workflows? Our team already demos ours at all-hands and posts in Slack.**

The reason is reach. In an Office Hours interview with Claude Code creator Boris Cherny, DoorDash co-founder and CTO Andy Fang said the company tries to get people to produce written artifacts as much as possible. People can talk about their workflows at an all-hands or in a team Slack channel, but Fang said a written artifact is something he can share with the entire company. He also called written artifacts scalable for two audiences: agents can pick them up and learn from them, and people can see more across the company. Fang reported some success and acknowledged a limit, saying the practice is hard to enforce uniformly in an organization of DoorDash's size.